A cursor in the Activity Feed of Anthropic's Compliance API is an opaque string, meaning its contents are not for the client to interpret. The client takes the value from one response, persists it, and passes it on the next request. Parsing the value is not allowed. In cursor-driven incremental reads, for instance, the `first_id` from a run's final response is stored and sent unchanged as `before_id` on the next run to fetch newer activities.